While adding "related articles" to a news site, a developer spends a day writing three ranking functions: one by angle between vectors, one by straight-line distance, and one by multiplying and summing. He plans to benchmark which finds the best matches among his `voyage-4` embeddings, the text vectors from Voyage AI (Anthropic offers no embedding model).

That comparison is unnecessary. Voyage AI embeddings work with cosine similarity, Euclidean distance, or dot product, and they are normalized to length 1. Cosine similarity therefore equals dot-product similarity, and cosine and Euclidean distance rank results identically. Dot product computes faster than cosine, so it is a practical pick. In Python:

```python
import numpy as np
import voyageai

vo = voyageai.Client()
docs = ["Rivers flood the valley.", "Markets rally."]
doc_embds = vo.embed(docs, model="voyage-4", input_type="document").embeddings
query_embd = vo.embed(["heavy rain"], model="voyage-4", input_type="query").embeddings[0]
print(docs[np.argmax(np.dot(doc_embds, query_embd))])
```